A prospect looked at the comparison chart Lucía's sales team hands out, saw her company ahead in every row, and said he didn't believe it. He also pointed out that a competitor had shipped one of the "missing" features months ago.

Both problems appear among the warnings in the competitive-brief skill of Anthropic's product-management plugin. Feature comparisons get stale fast, the skill says, so they should be updated regularly. They should also be honest about where competitors are ahead. In the skill's words: "A comparison that always shows you winning is not credible."

Lucía has two repairs to make. She rechecks each row against what rivals offer now and keeps doing so regularly. Where a competitor really does a job better, she gives it the higher rating and leaves that row in the chart.